How many errors were reported, and how do the measured p95 (95th-percentile) response latencies compare with a chosen threshold? Those two questions can be answered from synthetic Telnyx conversation quality records. The Telnyx AI plugin in the Claude marketplace includes a skill that interprets such records for exactly this error count and latency comparison, and its name is conversation-quality.